Playwright is Anthropic's example of an MCP (Model Context Protocol) server that can automate an agent's visual feedback loop, in which screenshots or renders go back to the model for checking. According to the September 29, 2025 article on the Claude Agent SDK, such a server can take screenshots of rendered HTML, capture different viewport sizes and even test interactive elements, all within the agent's workflow.